The general counsel of a private manufacturing company is about to sign off on a plan to review an acquisition target's contracts. Before approving it, he asks to see every item the default review will pull from each agreement.

That default is the "M&A Diligence — Standard" schema in the tabular-review skill of the corporate-legal plugin, part of Anthropic's claude-for-legal repository. It is built for buy-side review of a target's contracts and has 21 columns:

`counterparty`, `agreement_type`, `effective_date`, `term`, `auto_renewal`, `termination_for_convenience`, `termination_notice`, `change_of_control`, `assignment`, `exclusivity`, `liability_cap`, `indemnification`, `governing_law`, `dispute_resolution`, `most_favored_nation`, `minimum_commitments`, `ip_ownership`, `confidentiality_term`, `insurance_requirements`, `audit_rights` and `notices`.

He can treat the 21 as a base. The schema is meant as a starting point, with columns added or cut according to the deal's purchase agreement reps and request list.